**Sales wants to email customers that zero retention is live on our Bedrock setup. When is that okay?**

Hold the email until the final setup step. On Amazon Bedrock, that step starts with asking your Anthropic account team to confirm that zero data retention (ZDR) is on. After they confirm, move the traffic of eligible end customers to the AWS account, sending each customer's user profile ID in the request body. Don't tell end customers that ZDR applies before that.

Mind the recipient list too. On the models that your terms cover, ZDR is only for eligible business customers, and having a user profile doesn't make a customer eligible. Customers who aren't eligible belong in another AWS account that isn't opted in.